A freelance illustrator makes augmented reality effects for Snapchat and wants help from an AI while she works, without switching to a separate manual each time she gets stuck. She would rather describe what she wants in ordinary sentences.

The Claude marketplace lists a plugin called Lens Studio for this kind of work. Its listing describes it as an agentic AI system that helps people build, debug, and generate Lenses, the AR effects made for Snapchat and Spectacles. The listing says the extension brings AR development assistance directly into the user's workflow, and that the building, debugging and generating happen through natural language interactions. She can add it from the marketplace page with the Add to Claude button, after first launching Lens Studio 5.15 or later, since the extension needs an active Lens Studio session to connect.